`dontAsk` is a Claude Agent SDK permission mode that denies calls needing approval. Any tool call that would show a permission prompt is refused, and the app's `canUseTool` approval callback is not invoked for it. One exception exists: a mod the user installed can still approve some of those calls. Allow rules keep their effect in this mode, so most calls matching an allow rule run as usual.